**Which setting wins when a Claude Code marketplace's auto-update values disagree**

When a plugin marketplace auto-updates and you expected it not to, or the reverse, look at the settings files first. A value declared on the marketplace's `extraKnownMarketplaces` entry there outranks everything else in the lookup. Without one, Claude Code falls back to the value stored for that marketplace in `known_marketplaces.json`, its on-disk record of fetched marketplaces. The marketplace's built-in default matters only when neither place sets anything. In both locations the field to look for is named `autoUpdate`.